**Q: My cloud session in Claude Code on the web has three repos. Which one is the Changes pane showing, and does Claude know which repo my diff comment is about?**

The pane tells you. Claude Code 2.1.334 (December 1, 2026) improved cloud sessions with several repositories in Claude Code on the web: the Changes pane began naming the repository and could switch it, so you can move between your three repositories there.

As for comments, from that release diff comments usually told Claude which repository they referred to. "Usually" is the stated limit, so it isn't guaranteed for every comment. When a mix-up would matter, you can name the repository in the comment text yourself.